**How an image's shape tells which Claude limit applies**

An ordinary photo or desktop screenshot that Claude must shrink covers so many 28×28 pixel patches that it runs out of token budget while its longest side is still below the maximum. For nearly all such images, the visual token limit fixes the processed size. A long, thin image behaves differently: a wide panorama or a tall phone screenshot uses few patches across its short side, so its long side reaches the pixel cap first. Only in that elongated case is the size set by the edge limit.